`API key is invalid.` tells a Claude Compliance API client, with status 401, that the value it sent matches no usable key. Truncation or alteration during storage is one way this happens. Check the value the client transmits against the secret saved when the key was created. Because the full secret is displayed only once, at creation, a wrong stored copy can't be corrected by viewing it again, and a new key is needed.